Progressive disclosure is the system by which Claude reads a skill in levels. The first level is the metadata in skill.md, the skill's core file, which gives Claude just enough information to know when the skill should be used without loading all of its content. The second level is the markdown body of skill.md, which Claude accesses if needed after reading the metadata.